`automation-flow-generate` is a skill in the Salesforce Development plugin from the Claude marketplace. It generates Salesforce Flows, and it does so with the MCP tool `execute_metadata_action`. Its description says to use it when a user asks to create, build, or generate a flow. The flow types it names include Screen, Autolaunched, and Record-Triggered flows, the last in before-save and after-save forms.